**Now that Claude's message threads store the conversation server-side, can I drop my own message history and just check that each turn was saved?**

Keep your history, because there is nothing to check. With message threads, a beta feature of the Messages API, neither a create response nor a continue response tells you whether the API stored that turn. You learn the outcome only when you send the next continue request.

Your application therefore remains the source of truth for the conversation. Save every message yourself, and write the replay path at the start of the project. Replay means that when a continue request returns a 404 with `thread_not_found`, you resend the full conversation with `system` and `tools` in a new create request.